**`items.sources.model` in the Claude Tag Slack channels data source**

`items.sources.model` is a read-only object returned by `anthropic_beta_claude_tag_slack_channels`, a data source in the Anthropic Terraform provider, which is in public beta. For each listed Slack channel, it tells which settings level the channel's `model` value comes from. It has six nested attributes: `default`, `slack_channel`, `slack_default`, `slack_grid_channel`, `slack_parent_channel` and `slack_workspace`.

```hcl
data "anthropic_beta_claude_tag_slack_channels" "example" {
  slack_workspace_id = "T0123ABCD"
  include_inherited  = true
}

output "model_source" {
  value = data.anthropic_beta_claude_tag_slack_channels.example.items[0].sources.model
}
```